**Q: What does a grader prompt for Claude look like? A Python example would help.**

The Claude Cookbook recipe "Building evals" (March 3, 2024) uses a Python function, `build_grader_prompt(answer, rubric)`. It tells Claude that it will receive an assistant's answer and a rubric, meaning the criteria for a correct answer. The two inputs go in `<answer>` and `<rubric>` tags, and the function returns a single user message:

```python
def build_grader_prompt(answer, rubric):
    user_content = f"""You will be provided an answer that an assistant gave to a question, and a rubric that instructs you on what makes the answer correct or incorrect.
Here is the answer that the assistant gave to the question.
<answer>{answer}</answer>
Here is the rubric on what makes the answer correct or incorrect.
<rubric>{rubric}</rubric>
An answer is correct if it entirely meets the rubric criteria, and is otherwise incorrect.
First, think through whether the answer is correct or incorrect based on the rubric inside <thinking></thinking> tags. Then, output either 'correct' if the answer is correct or 'incorrect' if the answer is incorrect inside <correctness></correctness> tags."""
    messages = [{"role": "user", "content": user_content}]
    return messages
```

Pass the returned list as `messages` to `client.messages.create`.